**`data_retention_exemption` and `human_review_exemption`**

`data_retention_exemption` and `human_review_exemption` are two of the four Enterprise Frontier Safeguards (EFS) features listed under `programs.efs.features` on a Claude Platform user profile. The first lets the customer's traffic use models that normally require data retention. The second lets the customer's traffic use a workspace in which Anthropic Human Review is turned off. Each one carries a `status` of `active` or `inactive`, and a platform that offers EFS reads them by retrieving the profile with `GET /v1/user_profiles/{id}`.